Some connectors need a technical fix or check before an onboarding recipe can run on them: QuickBooks may be missing business profile details, and a HubSpot portal may hold no contacts. Naming those two products for that reason is not meant as a vendor recommendation. Anthropic's Small Business plugin (repository anthropics/knowledge-work-plugins) handles both cases in the connector-specific setup notes of its `smb-onboard` skill's onboard checklist, which frames them as prerequisites for a single connector, not as preferences.